A community radio station builds playlists with an agent, and a producer pastes a browser link into the team chat. It has `default` where the workspace goes, and it opens an error page instead of the run. The developer assumed the site would forward people to the right place.

The Anthropic Console does not do that for Claude Managed Agents. It has no session route that works regardless of workspace, and no automatic redirect. A `default` link to a session living in another workspace lands on a "Session not found" page.

For now, the producer can click the **Search workspaces** button on that page, which locates the session. The lasting fix is to build links as `https://platform.claude.com/workspaces/{workspace}/agents/sessions/{session_id}` with the ID of the workspace that the API key belongs to, and to reserve `default` for the organization's Default workspace.